**Adoption assessment: does the Anthropic PHP SDK cover our deployment targets?**

*Question put to the architecture group:* our product is a PHP 8.1 application that customers host on different clouds. Can one library reach Claude on all of them?

**Coverage.** Beyond direct access to the Claude API, the SDK integrates with six cloud platforms:

1. Microsoft Foundry
2. Claude Models on Google Cloud (Google managed)
3. Claude Models on Google Cloud (Anthropic managed), in beta
4. Amazon Bedrock (`bedrock-runtime`)
5. Amazon Bedrock (`bedrock-mantle`)
6. Claude Platform on AWS, in beta

Our plan should record that items 3 and 6 are beta.

**First target.** The customer we onboard next uses Microsoft Foundry. The class for that platform is `Anthropic\Foundry\Client`, and an instance comes from its static method, `Anthropic\Foundry\Client::withCredentials()`.

**Stability policy.** Releases follow SemVer (Semantic Versioning) conventions, with one stated carve-out. PHPDoc type definitions, the annotations in doc comments, are non-runtime, and improving them is regarded as non-breaking. We should expect such refinements to arrive without a major version bump.

**Where the package lives.** The code can be read on GitHub at `https://github.com/anthropics/anthropic-sdk-php`. The Packagist listing is `https://packagist.org/packages/anthropic-ai/sdk`. Note that the repository name (`anthropic-sdk-php`) and the package name (`anthropic-ai/sdk`) differ, and Composer takes the package name:

```bash
composer require "anthropic-ai/sdk" "guzzlehttp/guzzle:^7"
```

Guzzle appears in that command because it is the recommended HTTP client: the SDK sets it up for streaming with no extra work.

**Finding.** All three clouds on our list (AWS, Google Cloud and Microsoft Foundry) have a client. The PHP requirement of 8.1.0 or higher is met.